**Pull Request Description: Correct the Date-Format Rubric**

*A fictional PR from a team running `/claude-api hillclimb` on a Claude-powered invoice extractor. A variant is one round's version of the app, and baseline is the starting version.*

**What changed.** The eval rubric rejected dates in a format that the prompt explicitly asks for. This PR aligns the rubric with the prompt.

**Scope of the re-grade.** A new grader has to be applied to every variant, so baseline and v1 through v5 were all re-graded, and not only v5. Grading ran in place on the stored outputs.

**Comparison made before overwriting.** We set the old grades beside the new ones first, to count how many cases moved and to see whether the ranking changed.

| Variant | Old | New |
|---|---|---|
| baseline | 61 | 66 |
| v3 | 70 | 74 |
| v5 (previous best) | 73 | 78 |

Nine cases changed grade. Two conditions let the earlier rounds stand: v5 must remain first, and its margin over baseline must survive. It is still first, and the margin is 12 points under both graders, so the loop continues. A flipped ranking, or a margin shrunk to noise, would have meant the five rounds were tuned to the wrong signal. We would then have shown the user this table and proposed restarting from baseline.

**Not in this PR.** Two cases time out before producing output. That is a harness repair, tracked separately, and those cases are excluded from the denominator until it lands. One more case was scored zero with exhausted retries in its transcript. We settled the rule for such scored-in zeros before building the table and applied it to every row.